Grasp is a plugin listed in the Claude marketplace. It provides deal-work workflows, and those workflows are powered by Grasp's own tools for company lookup, table creation, import, buyers, transactions, table enrichment, contacts and market research. The listing carries an "Add to Claude" link and names the skills that come with the plugin.